# Lab Exercise: Fetch a Plugin Version for Review, Without an SDK

**Task.** Using raw HTTP and an Enterprise Admin API key, obtain the files of one plugin version from the Plugins API in a Claude Enterprise organization.

**Step 1.** List the plugin's version history.

```http
GET /v1/organizations/plugins/plugin_01Hq3vX8kZcN2mB7pR4tY9wL/versions
x-api-key: <Enterprise Admin API key>
anthropic-version: 2026-10-21
```

**Step 2.** Look up the chosen version with `GET /v1/organizations/plugins/{plugin_id}/versions/{version}`.

**Step 3.** Download its files with `GET /v1/organizations/plugins/{plugin_id}/versions/{version}/content`, sending the same two headers.

**Questions and answers**

*Why is `content-type` missing?* The header `content-type: application/json` accompanies requests that have a JSON body, and these three have none. The `anthropic-version` header has to be typed by hand here, whereas the SDKs and the `ant` CLI supply it for the caller.

*Which scope covers the exercise?* Every call is a `GET`, and `GET` endpoints accept `read:plugins`. The `write:plugins` scope goes with `POST` and `DELETE` endpoints. Some endpoints accept additional scopes, and two other scopes also permit reads.

*A classmate using an SDK saw `credential-exposure` in a plugin's `content_scan.reason` field, while a raw request returned `credential_exposure`. Who is right?* Both are. A request carrying the beta header `anthropic-beta: ce-plugins-2026-09-01` receives these values with hyphens in place of underscores. Raw requests like the one above leave that header out, but some SDK and `ant` CLI releases add it automatically. If the classmate upgrades to a release that does not send it, the values they receive will change.